"Can I just get a file I can open?" asks the bookkeeper at a theater company on Claude Enterprise. She wants Claude spend per production, and the company's web developer has no spare week for an integration.

No code is needed. The spend by project or tag page in claude.ai, at claude.ai/admin-settings/usage/projects, gives totals or a CSV file.

Two details matter before the developer points her there. The page covers only the periods that it offers. Its totals also include tags on chats and sessions, while Usage and Cost Analytics API reports by project and project tag count only the tags on claude.ai projects themselves. If she later needs spend loaded into the company's own systems, those API reports (beta, header `analytics-usage-cost-2026-08-24`, Claude Enterprise only) are the tool for it.